Some secrets can be written to Claude Platform and never read back, because API responses omit them entirely. OAuth tokens and client secrets held for Claude Managed Agents, which is in beta, work this way. Anthropic's key encrypts them even in an organization that has set up customer-managed encryption keys (CMEK). The term for these secrets is vault credential values.